**`active_seconds` and concurrent threads**

`active_seconds`, found in the `usage` object of a Claude Managed Agents (beta) session, measures the running time on which the session's runtime cost is priced. Running time is charged to list cost at $0.08 USD per hour. Where several threads work simultaneously, the session-level value counts the overlapping period a single time. SDK spellings are `usage.active_seconds`, `usage.activeSeconds` for Java and PHP, and `Usage.ActiveSeconds` for C# and Go.